A person looking in the Claude marketplace for a SQL and database client that works with Postgres and SQLite files on a Mac will find that description on the listing for Supersql. The connector bundled with this plugin points at the address mcp.supersql.app and carries the Supersql name. The plugin's page is claude.com/marketplace/plugins/supersql.